**Claude Desktop can't open my Mac's keychain. I managed to sign in anyway, but the built-in browser has forgotten my logins. What's going on?**

You're in a temporary sign-in state. For third-party (3P) deployments, Claude Desktop v20.12914.0 (2026-12-31) changed sign-in where a Mac's keychain or Windows' secure storage can't be opened. Sign-in works, but only until you quit Claude. Until then, some features don't work, work over SSH can end, and the built-in browser lacks its saved sign-ins, which is the symptom you describe.

Since you're on a Mac, try Restart Claude first. The keychain may open after that.